Readers of Sofia's news digest app on macOS stared at a spinner until the whole answer arrived. She switched to showing text as it came in and appended each new piece to her label, and now the opening sentences repeat over and over.

Streaming is the right feature, but appending is the bug. In Claude for Foundation Models, the beta Swift package that runs Claude through Apple's Foundation Models framework on the OS 27 betas, `streamResponse(to:)` on a `LanguageModelSession` returns the response incrementally, and each element is a cumulative snapshot:

```swift
let session = LanguageModelSession(model: model)
let stream = session.streamResponse(to: "Summarize today's top science stories.")
for try await partial in stream {
  print(partial.content)
}
```

Here `model` is a `ClaudeLanguageModel`. Because every `partial.content` holds the response so far, Sofia should replace the label's text with it on each iteration.